**Is the agent done, or is it the client's move?**

Before a script closes its stream from a Claude Managed Agents session (beta header `managed-agents-2026-04-01`), it needs to know whether the agent has finished. There is a state in which the agent is unfinished and the client owes the session something: an allow-or-deny answer to a paused tool call, or the output of a custom tool. That case is `requires_action`. The idle notification, `session.status_idle`, includes an object explaining the stop, for instance:

```json
{"type":"end_turn"}
```

That object is found in the event's `stop_reason` field.